Invited customers on Microsoft Foundry can use a Claude research preview alongside the regular lineup of deployable models, such as Claude Opus 5.6 and Claude Sonnet 5.6. An invitation is the condition for access, so having a Foundry resource is not sufficient. The research preview is named Claude Mythos Preview.